The SDK tool runner for Claude (beta) splits an agent's work in two. The developer writes the tool functions. The SDK calls the API, notices when Claude requests a tool, executes the matching function, feeds the result back and repeats until Claude stops calling tools. It is recommended over a hand-written loop and is the default for custom-tool agents on the Messages API. The exceptions are agents that need human-in-the-loop approval, custom logging, conditional execution, or async tools (slow calls answered right away with `status: "running"`).